Before implementing a call to the Zoom SCIM2 API, a developer should look up the exact scopes (the named permissions for that call) on the operation's page in the Zoom API Hub. The reason is that Zoom defines scope names separately for each operation, and the names are frequently granular. This advice appears among the notes of the SCIM2 reference in the Zoom Plugin for Claude, part of Anthropic's knowledge-work-plugins repository.